`tool_schema_changed` (kind `tools_changed`) identifies a preserved-thinking prefix break on the Claude API where the tool names are the same as before but a description or schema differs. The prefix check requires the conversation ahead of a replayed `thinking` block to be unchanged, and tool text counts. Usual sources are a date, a refreshed token, a live listing or a version embedded in a description. To fix it, freeze each tool's text for the conversation: store the definitions as sent and replay them. The `prefix_diff.py` script shows `tools: X description changed at char N`.